Jun inherited several hundred help pages with no indication of which are live, outdated or abandoned. He wants a consistent set of labels, and he isn't sure how to treat pages about a feature that no longer exists.

The customer-support plugin in Anthropic's knowledge-work-plugins repository defines a five-stage article lifecycle in its `/kb-article` skill. Draft means written and needing review. Published means live and available to customers. Needs update means flagged for revision because of a product change, feedback or age. Archived means no longer relevant but preserved for reference. Retired means removed from the knowledge base. The last two stages give Jun his choice for the obsolete pages: Archived if they should be kept for reference, Retired if they should be removed.